Who manages the offering decides how images reach Claude on Google Cloud. A team that plans to show images to an agent in Claude Managed Agents, as well as in Messages API calls, finds both listed without a base64-only note under Claude Models on Google Cloud (Anthropic managed). A team that encounters base64-only image sources, a request size limit below the Claude API's, and a vision entry for just the Messages API is looking at Claude Models on Google Cloud (Google managed).